Code with Claude: Extended San Francisco (May 7, 2026) was free to attend in person, according to Anthropic. Space was limited, however. Because of the demand for in-person attendance at Code with Claude, invitations to the Extended event were made to people who had already applied to Code with Claude.